Halfway through preparing a second machine for a marina's berth-availability tools, the developer stalls: which container images does it run, and which exact builds?

The first machine has the answer. A Docker Compose host added to a Claude Enterprise MCP (Model Context Protocol) tunnel takes its `.env` values from the file on the first host, the one that was set up first. The file holds the tunnel ID, the tunnel domain and two images identified by digest:

```bash
cat > .env <<'EOF'
TUNNEL_ID=tnl_01...
TUNNEL_DOMAIN=abc123.tunnel.anthropic.com
PROXY_IMAGE=us-docker.pkg.dev/anthropic-public-registry/images/tunnel-gateway@<gateway-digest>
TUNNEL_CLIENT_IMAGE=us-docker.pkg.dev/anthropic-public-registry/images/tunnel-client@<client-digest>
EOF
```

`PROXY_IMAGE` points to the `tunnel-gateway` image, and `TUNNEL_CLIENT_IMAGE` points to `tunnel-client`. He runs this in the added host's deployment directory, replacing the sample ID, the sample domain and both digest placeholders with the marina's own values from the first host.